Take a Claude Opus 5 agent with two tools, `get_weather` and `search_database`, in a turn where a tool must be used. If either tool will do and Claude may choose, the Claude API `tool_choice` to send is `{"type": "any"}`, which requires at least one call. If the database must be searched, the developer names it:

```json
{"type": "tool", "name": "search_database"}
```

Claude Fable 5 accepts these two values as well. Models without forced tool use, including Claude Opus 5.5 and Claude Sonnet 5.6, reject them with a 400.